The team behind a coding assistant wants every company that signs up to get enterprise safeguards on day one. One developer suggests switching them on for all new accounts and sorting out who qualifies a few weeks later.

That order doesn't work for this product, which is classified as a promptable offering. With Enterprise Frontier Safeguards (EFS), the classification of an offering as promptable or non-promptable sets which end customers (the company's own customers) can be served. A promptable offering can serve only eligible end customers with EFS, and they have to be eligible when the company first serves them.

The eligibility check therefore belongs in onboarding, ahead of the first service under EFS. A company that is eligible at that point can be served with EFS. One that isn't can still use the coding assistant with standard data retention and human review.